**Can I wing the Enterprise Frontier Safeguards setup and fix mistakes as I go?** *I usually click through a new console feature first and clean up later.*

That approach is risky here, because some setup choices for Enterprise Frontier Safeguards (EFS), in beta on Claude Models on Google Cloud (Anthropic managed), can't be undone. Settle three things before you touch anything:

1. **Workspaces:** which ones will run under EFS.
2. **Storage:** the cloud account and region for your Google Cloud Storage bucket.
3. **People:** a cloud admin to run the setup file that creates the bucket and a key, an Organization Admin to do the Claude Console work, and reviewers for Safety Cases.